**I've been assuming the regular Zoom meeting read scope also gets me data on meetings that have already ended, like who attended. Is that right?**

Yes, it does. The classic OAuth scopes reference that ships with the Zoom plugin for Claude (`partner-built/zoom-plugin` in `anthropics/knowledge-work-plugins`) associates five past-meeting APIs with both `meeting:read` ("View your meetings") and `meeting:read:admin` ("View all user meetings"):

- Get past meeting details
- Get past meeting participants
- List past meeting instances
- List past meeting's poll results
- List past meetings' Q&A

Get past meeting participants is the one that matches your attendance question. These APIs sit in the same lists as the general meeting reads, such as Get a meeting and List upcoming meetings.